**Q: I moved my program to CI because its Claude Console API key was getting blocked in Claude Code cloud sessions. Am I done, or is there cleanup?**

There's cleanup. Remove the key from every place where cloud sessions pick it up, so they stop using it:

- The cloud environment's variables and its setup script, which runs before Claude starts working. If the environment is a shared one, ask an Owner to remove it.
- The prompts of your cloud scheduled tasks.
- The `.env` files and repositories that sessions use.

The block behind this starts the week of December 14, 2026. It applies to Anthropic-hosted sessions with **None** or **Limited** network access, where your Console keys count as another organization's credential.